The technology lead at an asset manager has a system move to finish, pull requests piling up, thin test coverage and a stream of warnings to sort. She asks which of these an AI system should handle and which her engineers should keep. Anthropic's guide "The AI investment firm" treats her group as the back-office engineering, data, and security seat. Claude takes on migrations, tests, code review and alert triage. Architecture and what ships stay with the team. The reasoning, as Anthropic puts it in the guide, is that Claude can take on routine work while people focus on decisions and judgment. Her engineers therefore keep design of the architecture and the decision about what gets released.